Owen founded a scheduling app and is the Owner of its Claude organization. He can describe in a few sentences how his team handles an outage: who gets paged, where they gather in Slack, what they check first. Turning that into a series of forms is the part he keeps putting off.

Claude Tag on-call, which puts Claude on call for incident response in Slack on the Team and Enterprise plans, can be set up by conversation. The page at `claude.ai/oncall` opens on setup cards for tasks such as connecting monitoring tools, granting repositories, and picking Slack channels. Instead of working through those cards himself, Owen clicks the **Chat to set up on-call** button. Claude then interviews him, asking how his team runs incidents, and sets up the on-call from his answers.